# Intrinsic bars in a trademark knockout check

Some trademarks fail because of what they are, whether or not anyone registered something similar first. The `/clearance` skill, part of the ip-legal plugin in Anthropic's claude-for-legal repository, examines these intrinsic problems in a knockout check that runs before any database search. Eight bars are covered: generic, descriptive, deceptive or deceptively misdescriptive, primarily geographically descriptive or deceptive, primarily merely a surname, false connection, prohibited matter, and functional. The result is a list of flags for an attorney and not an opinion that the mark is clear.

Four of the bars ask what a word tells a buyer about the goods. In the skill's knockout table, a *generic* term is the category itself, as "Soap" is for soap; the mark simply names the thing. A *descriptive* mark stops short of that but directly describes a feature, function, quality or ingredient. The flag goes up when a consumer reading the mark knows what the product does with no imagination required.

The *deceptive or deceptively misdescriptive* bar concerns marks that misrepresent a material feature. Two conditions trigger the flag together: the mark suggests a quality that the goods lack, and that quality would matter. The *geographic* bar deals with marks that are primarily a place name, whether the goods come from that place or not. The table flags a place combined with a generic term, and a place used on goods whose customers would assume that origin.

Functionality works differently because the skill applies it to design marks and trade dress. A feature counts as *functional* when it is essential to use or when it affects cost or quality, so the flag is raised when a design mark's feature performs a function.